`managed-settings.json` is the file that carries organization policy for Claude Code, and that policy can block plugins. Claude Code 2.1.85 (March 26, 2026) tightened what a block means. From that release, a plugin blocked by the policy could no longer be installed or enabled, and it was hidden from marketplace views.